**Q: I have an MCP server in TypeScript that still depends on `@modelcontextprotocol/sdk`. Is there an automated way to move it to the new SDK version?**

Yes, there is an official codemod, a tool that rewrites your code automatically. The Node/TypeScript MCP Server Implementation Guide (SDK v2), part of the mcp-builder skill in Anthropic's anthropics/skills repository, says to migrate an existing v1 `@modelcontextprotocol/sdk` server by running it at the package root:

```bash
npx @modelcontextprotocol/codemod@latest v1-to-v2 .
```

The target is v2 of the MCP TypeScript SDK, whose server package is `@modelcontextprotocol/server`. Running the command is only the first part of the migration. The codemod marks the places it could not rewrite safely, and you then fix those yourself.